"Forum-Derived Top Questions (Video SDK)" is a reference file in the video-sdk skill of the Zoom plugin, a partner-built Claude plugin kept at `partner-built/zoom-plugin` in Anthropic's knowledge-work-plugins GitHub repository. The file, `skills/video-sdk/references/forum-top-questions.md`, is meant to be used as a checklist of what developers repeatedly ask about the Zoom Video SDK. Its topics are routing questions to ask first, signatures, lifecycle ordering, rendering and events, UI Toolkit questions, and React Native and Flutter.